**Searching, fetching, editing and running code: TypeScript SDK support dates**

For web access, Anthropic's TypeScript SDK added search capabilities for the Claude API in release 0.50.0 on 2025-05-09, then fetching on 2025-09-10, when release 0.62.0 supported `web_fetch_20250910`. Text editing received two tool versions: release 0.53.0 (2025-06-04) delivered `text_editor_20250429`, and release 0.58.0 (2025-08-05) delivered `text_editor_20250728`. For running code, release 0.61.0 on 2025-09-02 added the tool identified as `code-execution-2025-08-26`.